**Q: From my phone, can Claude Cowork get at files on my home computer, or drive its browser or screen? If so, what has to be running?**

It can, with one requirement. From web and mobile, three Claude Cowork features work only through Claude Desktop: local file access, browser use, and computer use (Claude operating your screen). The desktop app has to be open on your computer for them to work.

Browser use has an exception. The built-in browser needs Claude Desktop open, but Claude in Chrome can work with the app closed. Computer use also has its own limits: it runs on macOS and Windows but not Linux, and on Team and Enterprise plans it's in beta and needs an owner to turn it on.